Tool runner replies to skipped browser calls match the ones in Anthropic's hand-written loop. The tool runner is the helper in the Anthropic Python and TypeScript SDKs that can run the agentic loop for the beta browser toolset. After one call in a turn fails, it answers each later call of that toolset with an error `tool_result` that carries the call's `toolset_name` and reads "Not executed: an earlier action in this turn failed." A manual loop builds that same block in its own code.